A hotel's events technician has repurposed a meeting room and wants to put new labels on it and take old ones off. The Zoom Rooms API calls these labels tags and offers two operations on the room's own tag path. They are listed in `rooms.md`, in the Zoom plugin of the anthropics/knowledge-work-plugins repository.

```
PATCH  https://api.zoom.us/v2/rooms/{roomId}/tags
DELETE https://api.zoom.us/v2/rooms/{roomId}/tags
```

`PATCH` assigns tags to a Zoom Room, under the operation ID `AssignTagsToAZoomRoom`. `DELETE` un-assigns tags from a Zoom Room, under the operation ID `unassignZoomRoomTag`. The two IDs differ in capitalisation: the first starts with a capital letter and the second does not. The technician replaces `{roomId}` with the room's ID and checks the exact scopes on the Zoom API Hub operation pages.